**Bug-fix agent has no code to fix**

*We built an agent that patches failing builds, and I assumed the platform would check out the GitHub project for it. We use Claude Managed Agents (beta) with our own sandboxes. Who does the checkout?*

You do. A self-hosted sandbox gets no repository from Anthropic, because neither GitHub repositories nor files are mounted into it. When you create the session, put a reference to the failing revision, such as its commit SHA, in the session's `metadata`. Your spawn script or `--on-work` handler, which is the code that `ant beta:worker poll --on-work` calls for a claimed session, does the rest. It retrieves the session with `GET /v1/sessions/{session_id}`, reads the SHA and stages that revision's files into the working directory before any tool runs.